**Sign-in never completes in Claude Duet for Mac. Workaround?**

Two situations call for using Claude Duet on the web at claude.ai/duet instead of the Mac app.

The first is a Mac that uses Reduced Security on macOS 27. If that describes your machine and you can't sign in, go to claude.ai/duet.

The second involves your organization's single sign-on. When the organization requires a specific browser for it, sign-in may not finish inside Claude Duet for Mac, so use claude.ai/duet for now. You'll find the same account, chats, and tasks there that the Mac app would show.